An engineer building a cost dashboard for a code-review tool needs to predict how each prompt is divided on the bill. The prompts keep a code base summary stored for an hour and recent changes for five minutes.

When a request mixes those lifetimes (TTLs) in prompt caching, the Claude API locates three billing positions, each measured as a token count:

- `A` is the count at the last cache hit in the prompt, meaning a prefix found already stored. It is 0 if nothing hits.
- `B` is the count at the last 1-hour `cache_control` block after `A`. It equals `A` if there is no such block.
- `C` is the count at the last `cache_control` block.

The dashboard can label `A` tokens as reads, `(B - A)` as 1-hour writes and `(C - B)` as 5-minute writes.